**I precomputed accuracy and put it in my variant's `metrics` map, but the hillclimb report shows a different number. Shouldn't my value override it?**

No. In the hillclimb/v2 `state.json` schema, the optional `metrics` map on a `Variant` (one version being compared) has the shape `{ [metric_id]: number }` and is meant for summary-only metrics. Any metric that also appears in `examples[].results`, the per-example results keyed by variant id, is ignored in that map, because the UI derives it from the rows. Your accuracy figure is being computed from the row data.

Use the map for a number that has no per-example scores:

```json
{ "id": "v1", "metrics": { "overall_diversity": 0.62 } }
```

That value is appropriate as long as `overall_diversity` does not appear in `examples[].results`.